An owner with nothing connected can still get a full report. A CSV or XLSX file exported from the owner's own system stands in for live connections, and the report built from that file is the same one a connector would have produced. Owners with tool sprawl are said to live in this mode. Anthropic's Small Business plugin handles the case in its report-builder skill, which treats the upload route as supported and does not count it as a failure.